# `git symbolic-ref -q HEAD` in `stop-hook-nudge.sh`

`git symbolic-ref -q HEAD` decides which message `stop-hook-nudge.sh` sends when it finds unpushed commits. The script is the reference Stop hook for Claude Code self-hosted runners, in public beta on Team and Enterprise plans.

```sh
git -C "$d" symbolic-ref -q HEAD >/dev/null 2>&1
```

With `-q`, the command exits 1 on a detached HEAD, and the hook then asks Claude to create a branch and push it. Otherwise it asks Claude to push the branch checked out in the project directory, `$d`. Neither message includes the branch name, because a branch name is not trusted text.